An open-source chat widget on a bicycle-repair shop's site only speaks the chat-completions format, so the developer pointed it at Claude's compatible endpoint. To see what the widget sends, she put a small logging proxy in front of it.

API tracing on Claude Platform can take over that job. It exports spans, which are records of individual requests, to an OpenTelemetry destination. On December 15, 2026, coverage was extended to the OpenAI-compatible endpoint, `POST /v1/chat/completions`. These requests appear as `anthropic.chat.completions.create` spans, so filtering on that name isolates the widget's traffic.

The destination's content setting decides whether the conversation text comes along. A destination set to Full content also receives the prompts and responses of these requests. If a Full content destination already exists, expect customers' repair questions and Claude's answers to arrive there with the spans.